In a very long Claude API conversation, the point where two requests differ can fall past the comparison horizon of cache diagnostics. The API still handles the request normally and returns its response; only the explanation of the cache miss is missing. A developer who meets this turn after turn should work through prompt caching's manual troubleshooting checks. The response marks the lack of diagnostic information with a `cache_miss_reason` whose `type` is `unavailable`.